**What's off the table once Anthropic limits us to billing customers?**

Two groups of things, beyond paying for model requests yourself. The limit means that every model request must be billed to a linked user profile (your record for a customer) through Linked billing, a beta feature of Claude Platform OAuth.

First, only profiles whose `access_type` is `passthrough` can be billed. A request that bills an `application` profile is refused with `linked_billing_required`.

Second, you can't use anything that is unable to bill a customer. That covers Message Batches, Claude Managed Agents, and billable code execution. What remains is the Messages API (`/v1/messages`) without billable code execution and OpenAI SDK compatibility (`/v1/chat/completions`).